**How a Claude Academy course is completed**

Claude Academy is Anthropic's free site for courses and tutorials on AI and Claude. A learner earns a completion badge, the record of having finished a course, by passing that course's quizzes.

Time spent plays no part in this. The duration shown on a course, such as 4 hours, is an estimate meant to help with planning. Completion rests on working through the lessons and passing the quizzes, so a learner who finishes well under the estimate still receives the badge.

Quizzes have no retake limit. Every attempt is graded fresh, and an earlier failure is never held against the learner. One exception affects timing: Academy has a daily limit on completion badges, and a learner who has reached it finds that quizzes in courses where the badge is not yet earned stay closed until midnight US Pacific time.

Stepping away from a course does not erase work either. Choosing "Withdraw from course" on the course page takes the course off the enrolled list while keeping the progress, and enrolling again later resumes at the point where the learner stopped.

When a badge is earned, Academy emails a completion notification. This is currently the only email Academy sends. It serves as a transactional record of the credential, and for that reason it has no unsubscribe option.